**Q: I'm building a dashboard of how our organization uses chat projects. Is there a Claude API call that breaks activity down by project, and am I right that the results come back paginated?**

Yes on both counts. The Claude API has an endpoint called Get Chat Project Usage, which sits under the organization analytics paths. You call it with a GET request:

```
GET /v1/organizations/analytics/apps/chat/projects
```

It reports activity per project for a given day, so each query covers a single day and separates the activity by chat project. The results are paged with cursor-based pagination, which means you move through them using a cursor and not by page number.